On a quiet Friday, a data analyst at a brewery wants to see whether Claude can turn tasting-panel notes into label copy. It is her own experiment, and the calls should run under her own identity.

A personal key fits. It is a type of Developer API key, the secret that lets code call the Claude API. The type is determined by **Linked account**, the setting that says who the key acts as.

She opens `platform.claude.com/keys/api-keys` in the Claude Console, clicks **Create key** and names the key. If other ways to connect appear first, she clicks **Somewhere else**. Under **Linked account** she selects her own name, which is marked **(you)**, and the resulting key acts as her. She also chooses **Expires** and **Scope**, then copies the key, which the Console shows in full only once. Her role must allow key creation.